Each task on a storage destination in Enterprise Frontier Safeguards, a beta offering on Claude Platform on AWS, has a matching `aws-external-anthropic` IAM action. Connecting one requires `RegisterAccountExternalStorage`, and **Test setup** requires `ActivateAccountExternalStorage`. To look at a single destination you need `GetAccountExternalStorage`, while seeing them all takes the plural `ListAccountExternalStorages`. A new display name depends on `UpdateAccountExternalStorage`, and deletion depends on `DeregisterAccountExternalStorage`.